Aiko has a two-hour slot on Friday to connect Claude to her university lab's internal MCP (Model Context Protocol) server, and she wants everything gathered beforehand so the slot isn't spent hunting for access.

MCP Tunnels, in private beta, has four prerequisites. She needs a deployment target: a Kubernetes cluster if she uses Helm, or a VM with Docker and Docker Compose. She needs an Anthropic API token for the Tunnels API, which setup uses to provision the tunnel. She needs outbound network access for setup, for cloudflared (Cloudflare's tunnel agent) and for the MCP Gateway (the Anthropic-provided component that routes requests). And she needs one or more MCP servers running in the private network where the MCP Gateway can reach them.